Analyst ratings and price targets are two subjects that a user can raise with Claude after connecting a Webull account through the Webull plugin. In the plugin's tool list on the Claude marketplace, two tools are named for analysts and one is named for company profiles. The analyst tools are `get_analyst_rating` and `get_analyst_target_price`, and the company tool is `get_company_profile`.